`EnvironmentWorker.handle_item()`, the SDK method that services one already-claimed work item, is how memory stores work alongside the `ant` CLI poller in self-hosted Claude Managed Agents. The CLI worker does not mount memory stores: a session attaching one still runs, but `/mnt/memory/<store-name>/` holds nothing for the agent and no changes sync back. Keep `ant beta:worker poll --on-work` on the host and run `handle_item()` inside the per-session sandbox.